**Do I have to write a handler or host an index for the Claude API's built-in tool search tool?**

No. With the built-in variants (`tool_search_tool_regex_20251119` and `tool_search_tool_bm25_20251119`, available on Claude 4.5 and later models), the lookup happens on Anthropic's servers. Your code sees a record of it in the response, as a `server_tool_use` block:

```json
{
  "type": "server_tool_use",
  "id": "srvtoolu_01ABC123",
  "name": "tool_search_tool_regex",
  "input": { "pattern": "weather", "limit": 10 }
}
```

That block is not a request for you to act. Never send a `tool_result` whose `tool_use_id` is a `srvtoolu_...` ID; the API rejects a request that does. The calls you run and answer are the ordinary `tool_use` blocks aimed at your own tools.